**Q: The Research Desk seed command with `--reset` only clears demo state, right? My uncommitted edits should be safe?**

They aren't. In Anthropic's Research Desk workshop (`research-desk` in `anthropics/cwc-workshops`), this command discards uncommitted code changes in that directory:

```bash
npm run seed -- NVDA AMD --reset
```

Besides analyzing the tickers, it restores the workshop's TODO stubs with `git checkout HEAD -- .` and `git clean -fd src`, both scoped to the `research-desk` directory. It also clears `head_session_id`, so the live chat with the head-of-research agent starts a fresh conversation, and it clears the progress file of the bundled `/workshop` coach. What survives is `desk.json`, which records the resource ids, and `outputs/`, because both are gitignored.